**Chaining several `ant` steps in one job: flags, env vars or profile?**

*Experienced with the SDK, new to the CLI. My provisioning job will list federation issuers and then create rules through the Claude Admin API.*

Choose a federation profile. It caches the access token between commands, while flags and environment variables make every `ant` command exchange the identity token afresh. That repeated exchange fails for tokens that carry a `jti` claim, because by default Anthropic accepts such an identity token only once. GitHub Actions tokens have the claim. In your job, the listing command would use up the token, and Anthropic would reject the next command that presented the same one. Any Workload Identity Federation workload that runs more than one `ant` command should use a profile.